# Deprecated `/iq` Paths Compared with Current `/zra` Paths

Two path prefixes appear in the Zoom Revenue Accelerator API inventory that ships with the partner-built Zoom plugin in anthropics/knowledge-work-plugins. Operations under `/iq` are marked Deprecated, and operations under `/zra` are not. How much of each prefix appears differs from one tag (a named group of operations) to the next.

**Deals: an even split.** Of the 8 operations in this tag, four are deprecated and four are current, and they pair off one to one.

| Purpose | Deprecated | Current |
|---|---|---|
| List deals | `GET /iq/deals` (`listDealsDeprecated`) | `GET /zra/deals` (`listAllDeals`) |
| Get deal information | `GET /iq/deals/{dealId}` (`getDealInfoDeprecated`) | `GET /zra/deals/{dealId}` (`getDealDetail`) |
| Get deal activities | `GET /iq/deals/{dealId}/activities` (`getDealActivitiesDeprecated`) | `GET /zra/deals/{dealId}/activities` (`geAllActivitiesFromDeal`) |
| Delete activity from the deal | `DELETE /iq/deals/{dealId}/activities` (`DeleteActivityFromTheDealDeprecated`) | `DELETE /zra/deals/{dealId}/activities` (`DeleteActivityFromDeal`) |

The paths differ only in their prefix, but dropping the `Deprecated` suffix from an old operation ID does not produce the new one. The ID `geAllActivitiesFromDeal` is spelled exactly that way, with no "t" after "ge".

**Teams: one in eighteen.** The sole deprecated operation is `GET /iq/teams` (`ListAccountTeamsDeprecated`). Its current counterpart for listing account teams is `GET /zra/teams` (`ListTeams`). The other sixteen team operations use the singular form, `/zra/team`.

**CRM: no deprecated operations.** All 12 operations begin with `/zra/crm/`, so this tag has no `/iq` paths at all.

Paths under both prefixes are relative to the base URL `https://api.zoom.us/v2`.